**Rotate token** is the Claude Console action that replaces the token of an Anthropic MCP tunnel, the secret that authenticates the outbound tunnel connection. It invalidates the old token immediately. In the Docker Compose setup from `/create-docker-mcp-tunnel`, the next steps are to update `TUNNEL_TOKEN` in `.env` and bring up cloudflared, the tunnel agent, again:

```bash
docker compose up -d cloudflared
```